**Planning a multi-hour agent run on the Claude API. How do I keep Claude's MCP tools from shifting under it?**

Pin the tool list. The MCP connector, a beta feature that links the Messages API directly to remote Model Context Protocol servers, supports this because a server is free to change its tools at any moment. Send either `mcp-client-2026-09-15` or `mcp-client-2026-11-21` as your MCP beta header, whichever your platform accepts, and send only one of them. Under those headers the API records the list of tools each server returns, and you can pin that list. From then on, a change on the server side doesn't alter what Claude receives partway through the conversation. Pinning is itself in beta, and `mcp-client-2025-11-20` doesn't offer it.